# Questions and answers: storing Claude Agent SDK sessions in Postgres (Python)

**Is there a Postgres backend for agent transcripts?**
The Claude Agent SDK for Python has a reference adapter, `PostgresSessionStore`, that implements the `SessionStore` protocol for transcript storage. It lives in `postgres_session_store.py`, which you copy into your project. It is not packaged and not maintained as production code.

**Which driver does it need?**
It uses `asyncpg`, the native asyncio driver for Postgres. Install both packages with `pip install claude-agent-sdk asyncpg`.

**How is it connected to a query?**
Create a pool, wrap it in the store, create the schema, and pass the store in the options:

```python
import asyncpg
from claude_agent_sdk import ClaudeAgentOptions, ResultMessage, query

from postgres_session_store import PostgresSessionStore

pool = await asyncpg.create_pool("postgresql://...")
store = PostgresSessionStore(pool=pool)
await store.create_schema()

async for message in query(
    prompt="Hello!",
    options=ClaudeAgentOptions(session_store=store),
):
    if isinstance(message, ResultMessage) and message.subtype == "success":
        print(message.result)
```

**Can `create_schema()` be called more than once?**
Yes. It is idempotent because it runs `CREATE TABLE IF NOT EXISTS`.

**What does the table look like?**
Each transcript entry gets its own row in `claude_session_store`. The columns are `project_key`, `session_id`, `subpath` (default `''`), `seq` (`bigserial`), `entry` (`jsonb`) and `mtime` (`bigint`). The primary key is `(project_key, session_id, subpath, seq)`.

**What keeps entries in order?**
The `seq` column orders entries within one `(project_key, session_id, subpath)` key, and `load()` reads them with `SELECT entry ... ORDER BY seq`.

**How many statements does a write take?**
One. `append()` is a single multi-row `INSERT ... SELECT unnest($entries::jsonb[])`.